The Addgene plugin in the Claude marketplace provides five tools. They are `get_genbank_url`, `get_plasmid`, `get_viral_prep`, `list_plasmids` and `list_viral_preps`. Three of the names begin with `get_` and two begin with `list_`. The plugin's stated purpose is to search the catalog of Addgene, a nonprofit repository, for plasmids and viral preps through a connected Addgene account.